The operations lead for a podcast-transcript search tool swaps a broad AWS policy for a hand-written one. She copies over every `aws-external-anthropic` action for storage, workspaces, and keys, then considers the policy finished. Two permissions from a different AWS service are still missing.

The IAM principal that sets up Enterprise Frontier Safeguards (EFS), a beta feature on Claude Platform on AWS, also needs two AWS STS actions: `sts:GetWebIdentityToken` and `sts:TagGetWebIdentityToken`.

Principals with the `AnthropicFullAccess` policy already have both. A policy of your own must grant both actions, so one alone doesn't meet the requirement. She adds the pair to her custom policy alongside the `aws-external-anthropic` actions before the team begins EFS setup in the Claude Console, which is opened from the AWS Console.